**Moving customer registration from api.anthropic.com to AWS**

A team that registers end customers at `https://api.anthropic.com/v1/user_profiles` can keep its JSON body and its `anthropic-version: 2026-10-21` header when it switches to Claude Platform on AWS. The path `/v1/user_profiles` also stays. The host changes to `aws-external-anthropic.$AWS_REGION.api.aws`, where `$AWS_REGION` is the region variable, and SigV4 signing replaces the API key. The full address, `https://aws-external-anthropic.$AWS_REGION.api.aws/v1/user_profiles`, is the AWS form of Create User Profile.